**Q: We have no threat model at all. How do I get Claude to draft one?**

Begin with what Anthropic's guide "Using LLMs to secure source code" (May 27, 2026) calls bootstrapping, the first of two steps. Give the model what you would hand a new security engineer on day one: architecture docs, wikis, entry points, git history and past vulnerabilities. This helps with the implicit knowledge, trade-offs and design decisions that are hard to infer from code alone. Next, ask for a threat model that includes the system context, assets, entry points and trust boundaries. Finally, have the model cluster past bugs and list the relevant vulnerability classes. Make sure the result documents which vulnerabilities your team does and doesn't care about, and why.